**Q: How do I read only the markdown body of a plugin settings file, skipping the frontmatter? I've seen the frontmatter trick but need the opposite.**

The ralph-loop Claude Code plugin does this with `awk`. Its hook script `hooks/stop-hook.sh` needs the body of the state file `.claude/ralph-loop.local.md`, because that body is the next prompt to feed back to Claude. The relevant lines are:

```bash
RALPH_STATE_FILE=".claude/ralph-loop.local.md"

# Extract prompt from markdown body
PROMPT_TEXT=$(awk '/^---$/{i++; next} i>=2' "$RALPH_STATE_FILE")
```

The program counts `---` lines in the variable `i` and skips each marker with `next`. Once the count reaches 2, meaning the YAML frontmatter has closed, it prints the lines that follow. The result, stored in `PROMPT_TEXT`, is the content after the second `---` line.